**Decision guide: changing a Claude Enterprise spend limit that was raised automatically**

A Claude Enterprise member's per-user spend limit can carry an automatic raise, set when the member's spend-limit increase request is approved automatically. In the Claude platform's Spend Limits API, the raise appears as a `SpendLimitAutoRaise` object in the limit's `auto_raise` field. Anthropic reverts such a limit some time after the raise's `expires_at`, unless the limit is set to a different amount first.

**If the limit should revert,** avoid setting a different amount. What the revert does is described by `SpendLimitAutoRaiseRevertsTo`, which has two variants:

- `SpendLimitAutoRaiseRevertsToAmount` puts back the per-user amount that the member had earlier.
- `SpendLimitAutoRaiseRevertsToInherited` removes this limit, so an inherited limit applies again.

**If the limit should not revert,** set it to a different amount before the revert takes place. This works through the Spend Limits API or in claude.ai. The raise ends for good, and `auto_raise` becomes `null`.

**If you are thinking of writing the raised amount again,** the order of writes matters. Setting the same amount while the raise is active does not end it: the raise stays in place and the limit still reverts. After a different amount has ended the raise, however, a later write of the raised amount does not bring the raise back, and the limit is not reverted.

**If a raise has already ended,** the same limit can still receive a new one from an automatic approval in a later period.